Guests at a Seattle hotel ask the concierge agent for dinner spots and tonight's events, and the search results come back from other cities. Owen, the hotel group's developer, has been appending the city name to every question.

Claude Managed Agents (beta, header `managed-agents-2026-04-01`) lets him set this once on the agent. The web_search tool config accepts `user_location`, an approximate location used to localize search results. He includes it in `tools` on `POST /v1/agents`:

```json
{
  "type": "agent_toolset_20260401",
  "configs": [{
    "name": "web_search",
    "user_location": {
      "type": "approximate",
      "city": "Seattle",
      "region": "Washington",
      "country": "US",
      "timezone": "America/Los_Angeles"
    }
  }]
}
```

`type` is required, and `"approximate"` is the only supported precision. The other four fields are optional. `city`, `region` (a region or state name) and `timezone` (an IANA identifier) each take 1 to 255 characters. `country` must be an uppercase two-letter ISO 3166-1 code, so `"us"` and `"USA"` do not fit.